**Q: Where do I get a client ID for Claude Platform OAuth, and can any developer on our team do it?**

The client ID comes from an OAuth app, which is how your product is registered with Anthropic in Claude Platform OAuth (beta). The app is created in the Claude Console by an Admin of your Claude organization, so if you don't hold that role, ask a teammate who does. Creating it gives your product its client ID.

The app is also what your customers meet when they decide whether to approve you. Claude's approval page shows them three things about it: the name, the logo, and what the app is asking for. Pick a name and logo that customers will recognize as your product.